After a week of watching her genealogy research agent, a developer notices a pattern in the logs: every successful turn ends with an empty details field. She drafts a rule saying that empty details mean all is well.

Half of that observation is right. In Managed Agents, each refused turn ends with a `session.status_idle` event, and `stop_details` on that event is `null` for any turn that wasn't refused. The reverse doesn't follow. A refused turn can also carry a `null` `stop_details`, so an empty field proves nothing about success.

Her rule should instead look for a positive sign in either place: the turn was refused if `stop_details.type` or `stop_reason.type` is `"refusal"`. When `stop_details` is `null`, the stop reason still has to be checked. Refusals are always on in Managed Agents, with beta status on the Claude API and Claude Platform on AWS.